# Timeline: the fictional incident INC-2011 in Anthropic's On-Call Kit

Anthropic's GitHub repository anthropics/oncall-kit includes the file `test-fixtures/corpus/threads/INC-2011.md`, a short incident-channel thread. Its heading reads "INC-2011 — 2026-06-25 (FICTIONAL — test fixture)", so none of the events below happened. The thread models how an on-call engineer for CI (continuous integration) works an alert from first notice to resolution.

1. **Alert.** At 14:38 on 2026-06-25, alerts-bot posts that `ci-failure-rate` is firing and points to #ci-alerts.
2. **Acknowledgement.** The responder, Priya Shah, replies "on it."
3. **Scoping.** Shah breaks the failure rate down by pipeline for 6h and compares it with yesterday, using this query:

   ```
   sum(ci.test.failures) by (pipeline)
   ```

4. **Timeline check.** Next come the releases feed and the merges to `ci/` paths in the last 2h.
5. **Log reading.** Shah pulls one full failure log from the log store and describes the step as "reading it honestly, not just the summary."
6. **Root cause.** The stated cause is "runner image update env regression (second time)."
7. **Fix.** The remedy is given as "pin image."
8. **Resolution.** A final message marked `[+26m]` reports "metrics back to baseline" and resolves the incident.

Only the bot's alert carries a clock time. Shah's first reply carries the date, the last message carries the `+26m` offset, and the steps in between have no timestamp. Apart from alerts-bot, Shah is the only participant in the thread. The file header marks it as copyright 2026 Anthropic PBC under the Apache-2.0 license.